**Specific prompts in Claude Code**

A specific prompt lets Claude work efficiently in Claude Code with minimal file reads, which keeps token use down. An example names the change, the function, and the file:

```text
add input validation to the login function in auth.ts
```

A vague request such as "improve this codebase" does the opposite and triggers broad scanning. Since token costs scale with the amount of context Claude processes, the wording of a prompt affects what a task costs.